# Worked example: reading a Microsoft Entra token from an AKS pod before writing an Anthropic federation rule

A team runs a pod on Azure Kubernetes Service (AKS) with Entra Workload Identity and wants it to call the Claude API. From inside the labeled pod they fetch the Entra-issued token returned by the `client_credentials` exchange and decode it:

```json
{
  "iss": "https://login.microsoftonline.com/<TENANT_ID>/v2.0",
  "sub": "9f8e7d6c-1a2b-3c4d-5e6f-...",
  "aud": "<APP_ID>",
  "oid": "9f8e7d6c-1a2b-3c4d-5e6f-...",
  "tid": "<TENANT_ID>",
  "azp": "<IDENTITY_CLIENT_ID>",
  "ver": "2.0",
  "exp": 1775527120
}
```

Each claim maps to something they created:

- `sub` and `oid` repeat the object ID of the user-assigned managed identity.
- `azp` is that identity's client ID, equal to `AZURE_CLIENT_ID` in the pod.
- `tid` is the Entra tenant ID.
- `aud` is the client ID of the app registration that represents the Claude API audience.

A token from a managed identity on a VM would have this same shape.

They write the `match` block of the federation rule, the conditions Anthropic tests during the exchange:

```json
{
  "audience": "<APP_ID>",
  "claims": {
    "oid": "9f8e7d6c-1a2b-3c4d-5e6f-...",
    "tid": "<TENANT_ID>"
  }
}
```

The `audience` is copied from the decoded `aud` because the two must be exactly equal. It is not `api://AzureADTokenExchange`. That string is Entra's fixed audience for incoming Kubernetes service account tokens, used on the Azure federated credential and unrelated to the Claude API registration.

Every claim in the rule is present in the token, which matters because a rule that names an absent claim never passes. Had `ver` been `1.0`, the client ID would be in `appid`, and a rule matching `azp` would always fail.

They run the exchange at `POST /v1/oauth/token` and confirm success: a `200` containing an `access_token` with the `sk-ant-oat01-` prefix and `expires_in` in seconds.